A recruiting platform prototyped its interview scheduling agent in the Claude Console and now wants it in git. A developer retypes the settings into a Markdown file, applies it, and ends up with a duplicate agent.

`ant apply`, the CLI command (version 1.30.0 or later) that manages Claude API resources from files, manages only what appears in `claude-lock.json`, the lockfile of resource IDs. It has no way to adopt something made in the Console or with `ant beta:agents create`. A handwritten file describing an existing agent therefore produces a second agent.

The route that works is **Export as code** in the Console. That download ships with its own `claude-lock.json`, so applying it updates the resources built in the Console. From the downloaded directory, the developer runs:

```bash
ant apply .
```

The lockfile is then committed alongside the files.